Claude Code's Remote Control has two errors about its settings file. `Remote Control did not start, because sessions would skip part or all of the --settings file` stops Remote Control itself from starting. `The settings file <file> has changed since Remote Control started, so this session did not start` stops an individual session, and `<file>` identifies the file that changed.